**We use Claude Platform on AWS. I figured I could go straight to the Verification Portal and log in to apply for EFS. What's the right way in?**

Direct sign-in isn't available to you. On Claude Platform on AWS, and on Claude Models on Google Cloud (Anthropic managed), the Console is the only way to sign in to Anthropic's Verification Portal. To apply for Enterprise Frontier Safeguards (EFS, in beta):

1. Open the Console's Grants or Programs page at https://platform.claude.com/settings/grants and click **Open Verification Portal**.
2. Sign in, find the **Enterprise Frontier Safeguards** card, and click **Apply**.
3. Click **Start application** and follow the prompts.

Afterward, don't depend on your inbox alone. Anthropic sends the decision by email, but on these two platforms it might not arrive, so look in the portal as well.